Repeated searches during evaluation run faster in the September 2024 Claude Cookbook guide to Contextual Retrieval because a query that was already embedded is not sent to Voyage AI again. The Python `VectorDB` class looks the query string up first and calls `voyage-2` only on a miss:

```python
if query in self.query_cache:
    query_embedding = self.query_cache[query]
else:
    query_embedding = self.client.embed([query], model="voyage-2").embeddings[0]
    self.query_cache[query] = query_embedding
```

This dictionary is `query_cache`. It is written as JSON into the pickle file, next to the embeddings and metadata, whenever `save_db` runs.